**Q: Under Who can link, I see Test users only but not Any Claude user. How do I open my organization-only Sign in with Claude app to outsiders?**

The option that you get depends on approval. **Any Claude user** is available once Anthropic has approved the OAuth app, and it requires the homepage to be on a proven domain. **Test users only** is available when Anthropic hasn't approved it, which is your situation.

Before you save that choice, add up to 10 members under **Test users** on the **Settings** tab in the Claude Console. Then publish the app for review. Opening the app can stop members from signing in until Anthropic approves it, so list the people who most need access. Sign in with Claude is a beta service.